Someone who wants the Code Modernization plugin's live progress pane (early access) only on request can choose `command`, under which it waits for the button or for `/modernize-panel`. Someone who wants neither the pane opened nor the bar that stands in for it can choose `off`. Making no choice leaves `auto` in force, so the pane opens unprompted and its show bar is drawn whenever it is hidden. These are the three values of the `panel` option.